**Q: I left an MCP server out of the Finance group's permission policy, but one analyst still has it in Claude for Excel. Did I do it wrong?**

Probably not. Setting a server list in a group's permission policy without that server is the correct way to withhold an MCP server from a group, and in the Enterprise Admin Console it covers both the Claude for Microsoft 365 add-in and Claude Desktop. Check the analyst's other groups: a member keeps the server if another group they belong to has a policy that selects it. The exception is a tool rule, which removes the whole server from the add-in. A rule in one group's permission policy takes the server out of the add-in for every member of that group, even when another of their groups selects it without a rule.